Finding holes in a content program means comparing companies both by subject and by format. For subjects, the `/competitive-brief` skill in Anthropic's marketing plugin lists topics or themes in rows, notes what each company has published, and marks a gap, opportunity or parity. For formats, it records Y or N per company across eight types: blog posts, case studies, ebooks/whitepapers, webinars, podcast, video content, interactive tools and templates/resources. The skill, in the knowledge-work-plugins repository, names these tables Content Audit Comparison and Content Type Coverage.